A twelve-person agency that builds storefronts for furniture retailers subscribes to the claude.ai Team plan. Its technical director wants a script that pulls daily Claude Code statistics and is looking for a way to do that from the Team plan organization.

That route is closed: the Admin API isn't available to organizations on the claude.ai Team plan, and the Claude Code Analytics API is one of the Admin API's endpoints. A separate route exists if the company also has a Claude Console organization, because the Admin API can be used with that organization.

The director would authenticate with Admin API credentials for the Console organization, such as a Console Admin API key, and call `/v1/organizations/usage_report/claude_code`. The returned records cover only usage authenticated against that Claude Console organization, which limits what the script will show.